Confirming that Claude Code's OpenTelemetry export works depends on which signals you enabled. With a logs-only configuration, submit a prompt and then search the backend for the event named `claude_code.user_prompt`. If the configuration exports metrics, starting a session is the trigger, and the metric to look for in the backend is `claude_code.session.count`.